An author has spent a month outlining a novel with a plotting assistant on Claude Sonnet 5.6. Since the app's system prompt was edited, every new turn in that conversation ends in a 400 error, and the developer doesn't want the thread abandoned.

The edit made older thinking blocks fail the prefix check, which ties each block to the `system`, `tools`, and messages that preceded it. To let the conversation continue, send the beta header `thinking-binding-controls-2026-08-01` and set `thinking.block_binding.prefix_mismatch_behavior` to `"drop_block"`, with thinking on. The Claude API removes the invalid blocks and the request succeeds.

The dropped blocks aren't billed, yet dropping them can cost more. The value also governs only the request that carries it, so it belongs on each later request of this conversation. It shouldn't be applied across all conversations to hide errors.